# Exercises: predict the axt-verify exit status

`axt-verify` verifies an organization's Access Transparency transparency log (beta, Compliance API). It exits `1` for a verification failure, `2` for a usage or configuration error, and `3` when it could not complete. Name the status for each case.

1. `ANTHROPIC_COMPLIANCE_ACCESS_KEY` is not set.
2. The `--state` file was written for another organization's origin.
3. The `--save` file cannot be written.
4. The API answers `403` before any checkpoint has verified.
5. The API answers `403` to an inclusion proof request for an event the Activity Feed served.
6. Rate limiting outlasts the retries during `run`.
7. In `events FILE`, no published checkpoint covers an event's index within the wait.
8. In `events FILE`, the latest checkpoint covered the index at the start, yet no proof is served before the wait ends.
9. An input event's `organization_uuid` is not the `--org` value.

## Answers

1. `2`, as for a missing or malformed flag.
2. `2`. An unreadable state file gives the same status.
3. `3`. An unwritable state file also gives `3`.
4. `2`, and likewise for `401`.
5. `1`. A refusal with `400` or `401` fails the same way.
6. `3`, as for an unexpected response, or network and server errors that outlast the retries. Verified progress is saved to the state file, so run again. Once a run has succeeded, escalate a `3` that persists.
7. `3`. Try again later. The same event reported as not yet covered on two runs at least a day apart is escalated as a verification failure.
8. `1`.
9. `1`. A parent organization splits an export covering several children and verifies each part with its own `--org`.